Claude Sonnet 3.7 arrived on February 24, 2025, described by Anthropic at the time as its most intelligent model yet. As one model with two ways to think, Claude Sonnet 3.7 could produce near-instant responses or show its extended thinking step by step. Two other changes shipped on the Claude Platform that day: vision support for Claude Haiku 3.5, enabling it to analyze images, and a token-efficient tool use implementation that improved overall performance when using tools.